**`Stale sandbox mask files left by a killed session`**

This was the wording of Claude Code's sandbox mask file warning before v2.1.309. From that version the same warning reads `Sandbox mask files left behind at write-deny paths`. Both refer to 0-byte read-only placeholder files at paths the sandbox denies writes to, on Linux and WSL2 with filesystem isolation on. Before v2.1.257, `claude doctor` didn't flag the files, even though those older versions left identical placeholders behind when a session was killed.